**PHP dev here. A customer expanded the scope after my agent had started. Where does a bigger task budget go?**

Put it in the next request. A task budget (beta on the Messages API, header `task-budgets-2026-03-13`) is Claude's advisory token allowance for an agentic loop, and it can change partway through a task. Set a new `task_budget` inside the top-level `output_config` of the following request.

The PHP SDK spells these `taskBudget` and `outputConfig`, and so does Java. C# and Go use `TaskBudget` and `OutputConfig`.

There is a caching cost. The budget is part of the rendered prompt, so the new value won't match prompt cache entries created under the old one.